Context degradation is the phenomenon in which giving an AI model more context makes its answers worse. It runs against a natural instinct when prompting Claude or another AI model: to paste in the whole document, include every message, and add all the context that can be found. More information does not always mean better answers. As with a person cramming for an exam, there is a limit to how much can be held in mind at once, and material in the middle tends to disappear first.